Steel Blue and Silver are the two accent colors of Arctic Frost, a winter-inspired theme in the theme-factory skill of Anthropic's anthropics/skills GitHub repository. Steel Blue, with the hex code `#4a6fa5`, is the primary accent color. Silver, with the hex code `#c0c0c0`, has a different role and is assigned to metallic accent elements.